**Q: Session overrides in Claude Managed Agents get layered on top of the agent's config, right? So `tools` only needs the additions?**

That's a mistaken reading. Values in an `agent_with_overrides` object, the form that customizes an agent for one session, never merge with the agent's configuration. Whatever you send in `tools` becomes the session's entire tool list, so any of the agent's existing tools that you leave out are absent from that session.

Build the complete list first, then send it. In this Python example, `existing_tools` holds the agent's tool definitions to keep and `new_tool` is the addition:

```python
session = client.beta.sessions.create(
    agent={
        "type": "agent_with_overrides",
        "id": agent.id,
        "tools": existing_tools + [new_tool],
    },
    environment_id=environment_id,
)
```

To keep the agent's tools untouched, omit `tools` altogether.